Fernando, a systems administrator at a news agency, wants to see the default Claude Code settings for groups. In his Rust script he has been guessing at a special group ID such as "default" to pass to the per-group methods.

The default has its own accessor. In the Anthropic Rust SDK, Claude Code managed settings include a beta resource for the RBAC (role-based access control) group default:

```rust
client.beta().organization().claude_code().managed_settings().rbac_group_default()
```

Its path is `/v1/organizations/claude_code/managed_settings/rbac_group_default`, with no group ID in it. Fernando reads the default with `retrieve(RbacGroupDefaultRetrieveParams)`, a `GET` request, and changes it with `update(RbacGroupDefaultUpdateParams)`, a `POST` request. Each returns `BetaClaudeCodeRbacGroupDefaultManagedSettings`. The write method here is `update`, whereas the per-group resource `rbac_groups()` writes with `set`.